**Q: Does the step-down/step-right search over Claude models and effort levels ever fork, or is it a single path?**

It forks in exactly one place, called an overlap probe. Suppose tier k failed your eval's quality floor at low effort and then passed at medium, which makes the medium cell the incumbent with cost c*. Cells of tier k-1, the next tier down, may still be probed if their projected cost is under c*.

The comparison being tested is the smaller model working hard against the smarter model barely trying. The condition is a fail followed by a pass on the same tier, and the cost bound still applies: tier k-1 cells projected at or above c* stay pruned.